At a logistics firm, Henrik's dispatch app resends the same shift handover instructions with every request to the Claude API. A colleague on the operations side wrote those instructions and would rather not touch code to get them in place.

Turning the instructions into a Skill solves the repetition. A Skill is a folder containing a `SKILL.md` instruction file plus any scripts and resources, and it is uploaded once to a workspace. Later requests simply reference it by its ID. There are two ways to upload: directly on the Claude Platform, which suits the operations colleague, or programmatically, for example with `client.skills.create` in the Anthropic Python SDK, which suits Henrik. Either way, his app names the Skill's ID in the `container` setting of `messages.create` and turns on the code execution tool, which Skills require on the API.